`TelemetryDestination` is the object that the Claude API returns from Retrieve a Telemetry Destination (`GET /v1/organizations/telemetry_destinations/{destination_id}`). It represents one OpenTelemetry destination and describes four things: the OTLP/HTTP endpoint, the request headers that accompany every delivery to that endpoint, the content of the exported spans, and the workspaces that the destination covers.